A paralegal has just connected the team's Gmail and wants the litigation tool to notice, without making the supervising lawyer sit through setup again. The `cold-start-interview` skill in the litigation-legal plugin (anthropics/claude-for-legal) has a flag for this:

```
/cold-start-interview --check-integrations
```

It re-scans the available MCP connectors and refreshes the `## Available integrations` table in the practice profile CLAUDE.md without re-running the full interview. It is intended for use after setting up a new connector: DMS, document storage, Gmail, scheduled-tasks or CLM. The skill accepts one other flag:

```
/cold-start-interview --redo
```

That one re-runs the full interview and overwrites the practice profile, so it is the wrong choice for the paralegal, who only needs the integrations table refreshed.